**On Vertex-style setups where Google manages Claude for us, can Claude Mythos 5.2 reason after each tool result? What else can?**

Yes. The feature is interleaved thinking, meaning Claude reasons about a tool's output before its next call or its answer. On Claude Models on Google Cloud (Google managed), the Messages API offers it as available on Claude Mythos 5.2 and on these models too:

- Claude Mythos 5.1 and Claude Mythos 5
- Claude Fable 5.2, Claude Fable 5.1 and Claude Fable 5
- Claude Opus 5.6, Claude Opus 5.5, Claude Opus 5, Claude Opus 4.8, Claude Opus 4.7 and Claude Opus 4.6
- Claude Sonnet 5.6, Claude Sonnet 5.5, Claude Sonnet 5 and Claude Sonnet 4.6
- Claude Haiku 5.5